**How far back does the Usage and Cost Analytics API go? I want to backfill from 2025 with per-minute detail.**

2025 is out of reach. This beta API requires `starting_at` to be on or after January 1, 2026, and also within the last 456 days. That differs from the legacy Usage and Cost API, which accepts any date range and pages forward by bucket.

The span of each request is capped as well: at most 31 days, or 24 hours when `time_bucket_width=1m`. Setting `time_bucket_width` to any value makes `ending_at` required. For longer periods, split the range into several requests. A per-minute backfill therefore means requests of no more than 24 hours each, all with an explicit `ending_at`.